# Architecture decision record: a release-notes agent on Claude Platform on AWS

**Context.** We want an agent that drafts release notes, remembers our style choices between runs and reads tickets from our MCP (Model Context Protocol) server. We buy Claude through Claude Platform on AWS, which Anthropic operates.

**What the platform gives us.** Claude Managed Agents is available there with agents, environments, sessions, scheduled deployments, credential vaults, memory stores, webhooks, multiagent orchestration and self-hosted sandboxes. Compared with first-party, sessions need reauthentication after 6 hours of autonomous running, self-hosted environments can't use memory stores, and self-hosted workers authenticate through AWS.

**Decision 1: use a cloud environment.** The agent depends on a memory store. On this platform, creating a session that combines a memory store with a self-hosted environment is rejected, while cloud sessions attach memory stores as usual. First-party Claude Managed Agents would permit either environment type.

**Decision 2: expose the MCP server publicly.** Our first sketch relied on an MCP tunnel. Tunnels aren't currently available on Claude Platform on AWS, which supports only MCP servers exposed over the public internet.

**Decision 3: drop two items from the plan.** One proposal asked for fast mode, and another wanted to reuse a script written against OpenAI-compatible API endpoints. The platform currently offers neither. The script will be rewritten for the Claude API endpoints.

**Consequences.** We give up self-hosting for this agent, take on the work of publishing the MCP server, and plan a user-role event for any session that could run unattended beyond 6 hours.